**Bookmarked chats stopped opening**

A grants specialist returns from extended leave and clicks a browser bookmark to an old chat. It doesn't open. Typing the agency's usual Claude address brings up a different site from the chat page she remembers.

Her bookmark pointed to Claude for Government Web, the browser version she used before. Claude for Government release 2026.11.02.1 removed browser access to it, including its sign-in page and saved links to chats. The same release changed the agency's Claude for Government address to open the web portal, which is what she now sees.

Retrying the bookmark or hunting for the former sign-in page won't help, because both are gone. For her earlier chats and projects, the relevant feature is the import from Claude for Government Web into Claude Desktop.